An inline visual from Claude, meaning a diagram, chart or tool drawn within a chat answer, is often interactive but can come back static. In that case a short message is enough to get an interactive version: "let me adjust this" or "make it interactive." Inline visuals are in beta on all plans and work on claude.ai on the web and in the desktop apps, though not yet on mobile.